A systems technician at a design agency notices that the studio's Macs are running a Claude Desktop version more than a week behind the newest release. That puzzles him, because he deliberately chose the option that takes each release as it rolls out. In his managed configuration he typed the value as `Stable`, with a capital letter.

The capital letter is the cause. Claude Desktop's `releaseChannel` key (an enum, since version 3.1623.0) accepts `stable` or `staggered`, and the value has to be written in lowercase. A value the app cannot read, such as `Stable`, is read as `staggered`, the channel that usually updates on Thursdays and typically runs 7 to 14 days behind `stable`, security fixes included.

He corrects the value to `stable`. Leaving the key unset would also work, since `stable` is the default.